**Making Zoom Video SDK callbacks fire on Windows**

Callbacks from the Zoom Video SDK for Windows are delivered through Windows messages, so an application has to process those messages. If it does not, `joinSession()` appears to succeed but callbacks never fire, according to the `video-sdk/windows` skill in the partner-built Zoom plugin. The fix is to peek, translate and dispatch messages in an inner loop before running application logic and `Sleep(10)`. The skill calls this a Windows message pump and labels it critical.

```cpp
while (running) {
    MSG msg;
    while (PeekMessage(&msg, NULL, 0, 0, PM_REMOVE)) {
        TranslateMessage(&msg);
        DispatchMessage(&msg);
    }
    // Your application logic here
    Sleep(10);
}
```